**Pull request description: add secret-rotation helpers for Claude Managed Agents (Ruby)**

**What this adds.** Two small methods wrap the update calls of the Anthropic Ruby SDK's `client.beta` Managed Agents namespace, so that expired or replaced secrets are swapped on the objects we already have.

```ruby
def rotate_repo_token(client, session_id, new_token)
  listed = client.beta.sessions.resources.list(session_id)
  repo_resource_id = listed.data.first.id

  client.beta.sessions.resources.update(
    repo_resource_id,
    session_id: session_id,
    authorization_token: new_token
  )
end

def rotate_vault_credential(client, vault_id, credential_id, auth)
  client.beta.vaults.credentials.update(
    credential_id,
    vault_id: vault_id,
    auth: auth
  )
end
```

**Why two methods.** Our secrets sit in two places. A vault (the container for MCP server credentials) holds OAuth tokens, which `vaults.credentials.update` replaces. A GitHub repository mounted on a session has an `authorization_token`, which `sessions.resources.update` replaces.

**How the repository helper works.** It needs two requests. The list call finds the resource's ID, and the update call sets the new token. The update passes `authorization_token` alone; `url` and `mount_path` are not sent again.

**For reviewers: argument order.** Both SDK update methods take the nested object's ID positionally and the parent's ID as a keyword. That gives `credential_id` with `vault_id:` in one, and `repo_resource_id` with `session_id:` in the other. The list call differs, since its positional argument is the session ID.

**Known limit.** `listed.data.first` picks whichever resource comes first. Our sessions mount exactly one resource, the repository, so the choice is safe today. A session with more resources would need the helper to select the intended entry.